Ingrid, a platform engineer, has just opened a pull request with her first Model Context Protocol (MCP) proposal. The file name still begins with four zeros, and she is unsure whether a maintainer or a bot will fix it.

It is her job. SEP-1850, accepted on 2025-11-28, puts this step in the author's workflow for a SEP, which is an MCP proposal stored as markdown in `seps/`. Once the pull request number is known, the author amends the commit to rename the file to `{PR-number}-{slug}.md` and updates the header to `SEP-{PR-number}` and `PR: #{PR-number}`. If her pull request were numbered 2400, for example, the changes would be:

```
seps/0000-my-proposal.md  ->  seps/2400-my-proposal.md
SEP-2400
PR: #2400
```

The rename matters because a SEP's number is always the number of the pull request that introduces its file, and `0000` is only a placeholder.